**One coding assistant, routed between Haiku 5.5 and Sonnet 5.5**

*Our tool sends some coding jobs to Claude Haiku 5.5 and others to Claude Sonnet 5.5, and users often type while it's still working. Do both prompting guides touch on that?*

They do. Mid-turn user messages and verification on coding tasks are topics in both the Claude Haiku 5.5 guide and the Claude Sonnet 5.5 guide. Read each one, because a technique that names a model should be treated as measured on that model and tested against your own evaluations before you use it on the other.

The Haiku guide lists further differences from Claude Haiku 4.5: search, JSON output with your own tools, early stopping in long agent prompts, and system prompt adherence in chatbots. Effort levels and safeguard refusals are covered as well.